**Which field in the Claude API response tells me whether the customer or my own organization was charged under Linked billing? I've been digging through the message object and can't find it.**

There isn't one. With Linked billing (beta, header `user-profiles-billing-2026-10-01` on requests that send `billing_policy`), a billed request that succeeds returns an ordinary response with nothing about who paid.

Keep the record yourself: each time you send a request with `bill_to: "user_profile"`, which bills the customer's Claude organization, write it to your own logs. The Claude Console offers totals. Admin or Billing members of the customer's organization see your app's spend this month on their Linked platforms page within about a minute. On your User profiles page, **Requests** and **Tokens** count the request but **Your spend** doesn't.